A dream in Claude Managed Agents (research preview on the Claude API) is an asynchronous job that takes two inputs. The first is a memory store that already exists, meaning a store that agents write to while working; Claude verifies, deduplicates and reorganizes it. The second is a set of 1 to 100 sessions. Claude mines the past transcripts of those sessions for patterns and insights and folds what it finds into the dream's output.